Some decisions rest on comparing two sampled groups, including comparisons of raw counts such as purchases per visit, signups per visitor or failures per attempt. A skill in the Claude marketplace has a description that says to load it for decisions of this kind. Its name is `what-if-the-odds-maker-built-this`, and it is the one skill included in the plugin "What If the Odds-Maker Built This" by Lex from SigmaStudioz.